**Naming the audience and setting a length limit in a Cowork prompt**

Two prompt choices shape a call themes brief in Claude Cowork. Naming the audience, product and marketing, tells Cowork to write a brief that leads with what those teams act on, rather than a spreadsheet or a raw cluster dump. Setting a length limit of one page forces ranking by frequency, so the long tail of one-off mentions does not bury the themes that matter.